Marta teaches a TypeScript course and wants to show her students a real, complete plugin that they can read and then run. She picks the one behind Claude Code's `/diff` command from the anthropics/claude-code repository.

It is a mod, a Claude Code plugin whose behaviour lives in a hooks module, and every folder of this kind under `mods/` is a complete plugin. Each holds three parts: a `.claude-plugin/plugin.json`, a `hooks/hooks.json` that names the module, and TypeScript under `hooks/`. That TypeScript is typed against the plugin API's declarations through `import type … from 'claude-code'`, and the declarations are kept in the mods folder's `types/`. To read the mod while it runs from source, Marta has the class use:

```
claude --plugin-dir mods/diff
```